A platform engineer at a ticketing company gets a complaint about an odd agent reply. She opens the jump host, where the command-line admin tool was installed months ago, and runs its message lookup. The command fails, although the server itself is healthy after last night's move to self-hosted Claude Managed Agents 0.20.0.

The tool on the jump host came from the previous release. The old admin CLI's `find-message` command worked with 0.18.0 and fails against 0.20.0. The replacement is `cma-server-admin` from the new release's archive, the `.tar.gz` file used for the upgrade.

She should switch the jump host to that copy, then look through scripts and aliases for anything else that still calls the older CLI, so those lookups don't fail during the next investigation.